**`clear_at: "next_user_message"` in the Claude API**

The `clear_at` field makes a `role: "system"` message turn-scoped: it applies until the next user message and is then cleared. It is the recommended form for a one-turn reminder on models with preserved thinking, such as Claude Fable 5.2 and Claude Haiku 5.5, where earlier `thinking` blocks stay valid only while the conversation before them is unchanged. Append the message after the `tool_result` message it applies to. The field requires the beta `mid-conversation-system-clear-at-2026-08-21`.

```json
{"role": "system", "clear_at": "next_user_message", "content": "Run the tests before you report success."}
```